The diff panel in Claude Code, the `/diff` view that opens beside the conversation and updates while you work, has four requirements. Fullscreen rendering must be active, you must be in a git repository, the terminal must be at least 110 columns wide, and Claude Code must be v2.1.287 or later. In the classic renderer, `/diff` opens the diff dialog above the prompt instead of the panel.